Greta automates paperwork for a small publishing house. Her Python tool pastes the same house procedures into every prompt it sends to Claude, and a coworker suggests packaging that know-how once so it can be reused. The tool was frozen on 2025-10-15 with version 0.70.0 of the Anthropic Python SDK.

What the coworker has in mind is Agent Skills, an open standard. The Anthropic Python SDK added support for agent skills in version 0.71.0, released on 2025-10-16, one day after the version Greta froze. She needs at least 0.71.0 to work with skills through the SDK. If she is upgrading anyway, a later milestone is relevant: version 0.124.0, released on 2026-08-19, reported that the Files and Skills APIs were generally available.